**Version ranges, @latest, and PyPI versions block a plugin**

Running a package at `@latest` or at a version range stops a submission to the Claude plugin directory, and so does starting Python code with `uvx <package>==1.2.3`. The accepted forms are an exact version, like `npx -y <package>@1.2.3`, and for Python `uv run` from a lockfile. The rule covers commands that download and run a package, called package launchers: `uv run`, `pipx run`, `uvx`, `yarn dlx`, `pnpm dlx`, `bunx`, and `npx`. The blocking findings are titled **Can’t confirm which code runs** and **Can’t confirm which Python code runs**.